**Q: Once a Claude API conversation is cached, am I stuck with its tools, system prompt and effort level? I assumed any change forces a cache miss.**

Only if you edit the top-level request. Prompt caching on the Claude API is a prefix match, so changing tool definitions, system prompt content or `effort` up there invalidates cached content. Each of these three changes has an alternative: express it as a system message inside `messages[]`, placed after the cached prefix, so the earlier bytes stay identical.

Check each one separately before you rely on it. The three escape hatches are not gated together, and each has its own supported models and header rules. System prompt updates need no beta header, while tool changes and effort changes each require a beta header of their own.